**A Claude Code command for Max, Ultra, and Team Premium seats**

Pro subscribers and Enterprise users are both left out of one Claude Code command that Max and Ultra subscribers get. Team members get it too, provided that they hold a Premium seat. That command is `/big-bets`. A person signed in to Claude Code with a claude.ai account who wants to run it therefore needs Max, Ultra, or a Premium seat in a Team organization.